`anthropic.BetaMessageNewParams` is the parameter type for `client.Beta.Messages.New`, the Claude Go SDK call used when a struct serves as the structured outputs schema (a beta feature). Its `Messages` field is a `[]anthropic.BetaMessageParam`, filled with `anthropic.NewBetaUserMessage(anthropic.NewBetaTextBlock("..."))`. The struct's fields carry `json` tags, and the SDK generates the JSON schema from the struct and transforms it.

```go
type Lead struct {
	PlanInterest string `json:"plan_interest"`
}

var lead Lead
params := anthropic.BetaMessageNewParams{
	Model:     anthropic.ModelClaudeOpus5_6,
	MaxTokens: 1024,
	Messages: []anthropic.BetaMessageParam{
		anthropic.NewBetaUserMessage(anthropic.NewBetaTextBlock("John wants the Enterprise plan.")),
	},
	OutputConfig: anthropic.BetaOutputConfigParam{
		Format: anthropic.BetaJSONOutputFormatParam{Schema: &lead},
	},
}
_, err := client.Beta.Messages.New(context.Background(), params)
```